**Design note: outside information for a space-news assistant on the Claude API**

*Goal.* Readers ask about current missions, and the assistant needs facts from outside the conversation. The mechanism is tool use, also known as function calling, in which Claude calls functions that either we define or Anthropic provides. Claude weighs the user's request against each tool's description, decides whether a call is warranted, and emits a structured call.

*Phase one: web search.* We start with the web search tool because it is a server tool, meaning that it runs on Anthropic's infrastructure. In the Python SDK with `claude-opus-5-6`, one entry in `tools` turns it on:

```python
import anthropic

client = anthropic.Anthropic()
response = client.messages.create(
    model="claude-opus-5-6",
    max_tokens=4096,
    tools=[{"type": "web_search_20260209", "name": "web_search"}],
    messages=[{"role": "user", "content": "What is the latest on the Mars rover?"}],
)
print(response.content)
```

The search happens on Anthropic's side, and cited results come back in this same response. Our service needs no search code.

*Other server tools.* `web_fetch`, `code_execution` and `tool_search` belong to the same family. With each of them we see results directly and handle no execution.

*Known exception.* That convenience has one condition. It does not hold when Claude calls a server tool in the same group of parallel tool calls as one of our client tools, the tools that run in our own application. Phase one has no client tools, but we must revisit this point when we add one.

*Phase two: MCP.* The editorial team keeps its archive behind a Model Context Protocol (MCP) server. Claude Platform's MCP connector is the feature for connecting Claude to MCP servers. If we decide instead to build our own MCP client, the guide is at modelcontextprotocol.io/docs/develop/build-client.